Who makes the bucket, and who makes the key that encrypts it? You do, in both cases, and you create them inside your own cloud account, whether you picked Amazon S3 or Google Cloud Storage. This division of work is part of customer-owned storage, the feature of the Enterprise Frontier Safeguards (EFS) beta that keeps workspace data in your bucket rather than in Anthropic-managed storage.